Mounting a directory that no tool needs, or running under a user with broad rights, widens what an agent's tool calls can touch. In a sandbox that you host for Claude Managed Agents (beta), a tool operates with exactly the permissions of your process. Trim the mounts to the required directories and give the process user the least privilege that works. The responsibility these steps address is termed tool-execution blast radius, and the self-hosting developer owns it.